A plant nursery chain already plans a customer chat helper, and now its store managers want one of their own for stock levels, prices, listings, and seasonal campaigns. The developer asks whether he should bolt those jobs onto the customer-facing connection.

Claude for commerce, an open-source blueprint to fork and adapt, keeps this work in a separate merchant agent for the people running the store. The merchant agent has its own backend interface, through which it reaches your analytics, catalog, inventory, pricing, and campaign systems. He implements that interface over the nursery's services.

Five skills cover the merchant agent's work: performance insights, inventory and operations, catalog and listings, pricing and promotions, and marketing campaigns. Working implementations exist on the Messages API, the Claude Agent SDK, and Claude Managed Agents, all at github.com/anthropics/commerce-agents.